# Design note: controlling who sees what in Claude Code 2.1.353

Claude Code 2.1.353 (December 18, 2026) added several features that decide what a command or the model can reach. They apply in different environments and are easy to confuse.

**Self-hosted runner: the session token.** The flag `--hide-token-from-sandbox` gives commands in the Bash sandbox a stand-in for the session token. It withholds something from commands. Windows is excluded.

**Claude Code on the web: network secrets.** The prefix `with-network-secrets` works in the opposite direction, granting access to a command. It belongs in a cloud environment's setup script, placed before a command so that the command can use the environment's network secrets. A company's own registry is a typical case:

```bash
with-network-secrets npm install
```

**Mods: app-only MCP tools.** An MCP tool can be marked app-only with `_meta.ui.visibility: ["app"]`. The release added an `{ asApp: true }` option to `$.mcp.call` so that Mods can call such tools. The tools stay hidden from the model.

**Self-hosted runner: Claude Tag.** Teams that host their own environments also gained support for Claude Tag configurations through `claude self-hosted-agent-proxy`, released as a public beta on Linux.

| Feature | Where | Limit |
|---|---|---|
| `--hide-token-from-sandbox` | Self-hosted runner | Not on Windows |
| `with-network-secrets` | Claude Code on the web | Cloud environment setup scripts |
| `{ asApp: true }` | Mods | Tools remain hidden from the model |
| `claude self-hosted-agent-proxy` | Self-hosted runner | Public beta, Linux |